# Troubleshooting `self-hosted-runner decode-token` in wrapper scripts

These entries apply to Claude Code self-hosted environments, a public beta on Team and Enterprise plans. A wrapper script runs inside the session before Claude starts and can decode the session's JWT with the runner binary's `self-hosted-runner decode-token` subcommand. A typical line that reads the creator's identity looks like this:

```bash
"$CLAUDE_RUNNER_CLAUDE_BIN" self-hosted-runner decode-token | jq -re '.act.email // .act.sub'
```

**The downstream system received the word `null`.** The script probably used `jq -r`. With `-r` alone, a missing claim prints the literal string `null` and `jq` exits zero, so the bad value passes silently. Switch to `jq -re`, which exits non-zero when the claim is missing. The filter above returns the email address when present and otherwise the `act.sub` subject, `user:<id>` or `agent:<id>`.

**The command printed no claims and exited with code 1.** Either the keys couldn't be fetched from the JWKS endpoint, where Anthropic publishes its verification keys, or the token couldn't be verified. The reason goes to stderr, so read that stream. Adding `--no-verify` is not a fix for the wrapper: that flag is only for offline inspection where the JWKS endpoint is unreachable.

**The claims belong to a different token than the one piped in.** The subcommand looks for its input in a fixed order: a positional argument first, then `CLAUDE_CODE_SESSION_ACCESS_TOKEN`, then piped stdin. The environment variable comes ahead of the pipe. To decode a specific token, pass it as the positional argument.

**The script calls plain `claude`.** That name resolves through PATH. Wrappers receive the absolute path to the runner's own binary in `CLAUDE_RUNNER_CLAUDE_BIN`. Invoke that path so the decode runs on the same binary the runner itself uses.